Counting words as they scroll past is how a greeting-card verse generator currently estimates how much output Claude produced. The shop's Rust developer knows the estimate is rough, but she believed that nothing was left to ask once the stream had been read to the end.

An accumulating stream in the Claude API Rust SDK, one opened with `accumulate()` before `.await`, builds the final message along the way. After the event loop finishes, `final_message()` can still be awaited, and the result carries the output token count at `message.usage.output_tokens`.

```rust
let mut stream = client.messages().create_stream(params).accumulate().await?;
while let Some(event) = stream.try_next().await? {
    if let Some(text) = event.text_delta() {
        print!("{text}");
    }
}
let message = stream.final_message().await?;
println!("\n{} output tokens", message.usage.output_tokens);
```

The customer still watches the verse appear, and the last line reports the number from the API's usage data in place of her word count.